`bitmovin-encoding-live` is a skill in the Bitmovin plugin for Claude that guides a user through creating and starting a Bitmovin live encoding. The options it covers are RTMP, redundant RTMP and SRT, plus a custom-built template that is assembled from the user's own free-text description of their use case.